**New to all this and on a Mac. I want the Lua plugin for Claude Code, and I think I can get the language server through Homebrew. Is that correct?**

Yes. The README for lua-lsp, Anthropic's Lua language server plugin for Claude Code in the anthropics/claude-plugins-official repository, lists Homebrew as its macOS installation route. The command is:

```bash
brew install lua-language-server
```

Note that the package is named `lua-language-server`, while the plugin is named lua-lsp. The Homebrew command installs the Lua language server itself. The plugin is described as providing code intelligence and diagnostics for Claude Code, and its supported extension is `.lua`.